Before running a training session, an on-call lead wants to know how the practice outage is built, so that he can judge whether the agents' answer is complete and see where they find their clues.

The fictional scenario in Anthropic's "Ship Your First Managed Agent" workshop has three pages, meaning on-call alerts, but only two root causes. It also contains a decoy: errors that fix themselves.

The mock evidence sits in two places. `app.log` holds 74,000 lines of JSON logs, which the agents grep in their sandbox, the cloud container. `metrics.json`, `deploys.json` and `diffs/` are what the custom tools return. Custom tools are functions the cloud agent calls over the event stream, and their handlers run on the user's machine, not in the cloud. He can watch the split in the dashboard, where tool calls are marked `sandbox` or `local`.